To give meeting participants an immersive, full-screen experience inside the Zoom client, a Zoom App first declares the two capabilities for running and clearing a rendering context. It names them in the `capabilities` array passed to `zoomSdk.config`, using the `zoomSdk` object imported from the `@zoom/appssdk` package:

```javascript
import zoomSdk from '@zoom/appssdk';

// Layers API for immersive experiences
await zoomSdk.config({
  capabilities: ['runRenderingContext', 'clearRenderingContext']
});
```

This is the Layers API configuration given in the in-meeting apps guide of the partner-built Zoom plugin for Claude, kept in the anthropics/knowledge-work-plugins repository on GitHub.